A connector URL for an MCP server behind a Claude Enterprise MCP tunnel should carry the server's final path, down to any trailing slash. For instance, if the server redirects `/mcp` to `/mcp/`, the connector URL should end in `/mcp/`. The sign that this correction is needed is a server response of 301, 302, 307, or 308, logged by the proxy as `request completed`.